**Our stack uses three Claude tiers: Opus for research summaries, Sonnet for customer replies and Haiku for routing. We want Claude Opus 5.6, Claude Sonnet 5.6 and Claude Haiku 5.5. Can one person read the Opus guide and apply it to all three services?**

Assign each service its own reading, because Anthropic documents these upgrades separately. The Claude Opus 5.6 migration guide applies to your research summarizer, the Claude Sonnet 5.6 migration guide to the reply service, and the Claude Haiku 5.5 migration guide to the router. All three are model-specific guides for moving from earlier Claude versions. One person can own the project, but that person has three guides to work through, each matched to the model a service is moving to.